`multiagent.subagents.predefined_agents` is the list in which a Claude Managed Agents coordinator (beta, type `multiagent_20261001`) names the agents it can delegate to, known as its roster. The list takes up to 20 entries, meaning 20 unique agents. An entry is not used up by a single delegation: the coordinator may spawn multiple copies of any rostered agent. How many run is governed by a separate limit of 25 child threads per session, idle ones included, where a thread is the context-isolated event stream that each agent runs in.